**Path format in the `statusLine` `command` string on Windows**

The `command` string of Claude Code's `statusLine` setting names the script that fills the status line, the bar at the bottom of the interface. On Windows, write file paths in this string with forward slashes. The `~` shorthand is also accepted and expands to your Windows home directory. Avoid backslashes: Git Bash, which runs the command when it is installed, treats unquoted backslashes as escape characters.

```json
{
  "statusLine": {
    "type": "command",
    "command": "~/.claude/statusline.sh"
  }
}
```